**Q: I'm a bit nervous about running claude-md-improver. My understanding is that it starts rewriting my CLAUDE.md as soon as it finds a problem. Is that how it works?**

No. The claude-md-improver skill, from the CLAUDE.md Management plugin in anthropics/claude-plugins-official, can write to CLAUDE.md files (Claude Code's project context files), but writing is the last of its five phases:

1. Discovery
2. Quality Assessment
3. Quality Report Output
4. Targeted Updates
5. Apply Updates

Two instructions stand between finding a problem and editing a file. The skill tells Claude, "ALWAYS output the quality report BEFORE making any updates." It also tells Claude to ask the user for confirmation after the report and before updating. Changes are applied only after user approval.